To detach from an attached background session in Claude Code without ending its `/loop`, version 2.1.295 offers a route from the idle prompt that leaves the pending wakeup untouched, so the loop carries on after the user leaves. Esc is the key that stops the loop. The keystroke that detaches and lets it run is Ctrl+C, pressed twice.